Pasting whole spreadsheets and source files into the opening message is how a bike-share startup's analytics assistant currently receives its materials, and the messages have become unwieldy. With Claude Managed Agents, the optional `resources` array on session creation is the intended route. It attaches files, GitHub repos or memory stores to the container, the isolated compute instance where the agent's tools run, at startup. The ride data and the analysis repo are then in the workspace for the agent's bash and file operations.

One exception affects planning. Memory stores are session-create-only: they cannot be added later via `resources.add()`. If the startup wants a memory store available during a run, it has to be listed in `resources` on the `client.beta.sessions.create()` call itself, alongside the required `agent` and `environment_id`.